**Q: My company gave me a Team Standard seat, and I also have a personal Pro plan. A colleague says Opus 4.6 with the 1M window in Claude Code is only for Premium seats. Is that right?**

Your colleague is mistaken. Opus 4.6 with the 1 million token context window is included with the subscription on Team plans, and that covers both Team Standard and Team Premium seats. It's also included on Max, Ultra, and Enterprise plans.

Pro is the exception among subscriptions: there, Opus 4.6 with 1M context requires usage credits, and the tokens are billed to those credits. On either account, Opus 4.6 reaches 1M only through its `[1m]` variant, which you select in Claude Code like this:

```text
/model claude-opus-4-6[1m]
```